A platform engineer who runs her team's containers would like an agent to query the database straight from a shell, inside an image that she hosts. In Anthropic's MongoDB example she notices one directory that no Python file refers to and suspects it is leftover clutter.

The directory is `self_hosted_sandbox/` in the `mongodb_on_cma` package of the claude-cookbooks repository, and it matches her goal. It is the Docker image for Path B of the "Fraud Review Agent with MongoDB Atlas and Claude Managed Agents" cookbook. Path B is a self-hosted sandbox with `pymongo` inside. On this path the agent queries MongoDB from `bash`, and the MongoDB credential, `MONGO_URI`, is an ordinary container environment variable. She found no references because the directory is not a Python module and nothing imports it.